**Don't wait for idle to learn that a call needs you**

One script is computing while another script's call awaits your answer. The thread remains `running`, as it also would if the agent were responding or the server were executing a call. Because a single `running` thread is enough to keep the session from idling, a call can be pending with no idle status in sight. This timing comes from async tools, the Claude Managed Agents beta feature, which introduces no new status, stop reason, or event type.